# Reasonable Measures in a Trade Secret Triage

Anthropic's claude-for-legal repository on GitHub contains a plugin called ip-legal. One of its skills, `infringement-triage`, instructs Claude to produce a list of flags on possible infringement rather than a finding. In trade secret mode, one part of that list concerns the steps an owner took to keep its information secret.

The skill directs Claude to review five kinds of protective measure. The first is nondisclosure agreements (NDAs) with employees, contractors and counterparties, where the questions are what they cover, whether they were signed and whether they were enforced. The second is access control. The third is marking, meaning confidentiality legends placed on documents, code and data. The fourth is exit interviews and the return of materials when someone's engagement terminates. The fifth is a trade-secret policy and training.

Access control comes in three types. Technical controls are role-based. Physical controls are things such as doors and badges. Organizational controls limit information to people who need to know it.

The instructions stop short of a judgment. Claude is told to flag which measures are in place and which are missing. It is not to decide whether they were reasonable, because "reasonable" depends on the specific facts. In the skill's words, the triage "does not decide whether the measures were reasonable — it lists them."

These flags make up one of three groups in the trade secret output. The other two cover secrecy and misappropriation. Each group shows what cuts toward each side, and the matter is routed according to posture.